Giving every employee every Agent Skill in the company works against reliable selection, since loading too many Skills at once can cause relevant ones to be missed. An enterprise should give each person a focused active set instead. To build that set, look at what a role does day to day, include the Skills that serve those workflows, and leave the others out. Groups of Skills organized this way, by organizational role, are called role-based bundles.